Shirin administers laptops at a manufacturing company where web traffic passes through a TLS proxy. The proxy's certificate is already installed in each operating system's certificate store, and she wants Claude Code to connect without a separate setup step on every machine.

Claude Code 2.1.101 (April 10, 2026) began trusting the OS CA certificate store by default. A CA, or certificate authority, issues the certificates that a program accepts for encrypted connections. With the operating system's store trusted, enterprise TLS proxies worked without extra setup, so Shirin's task was to get the laptops onto version 2.1.101 or later.

The default could be switched off. To use only the CAs bundled with Claude Code, a user set an environment variable:

```bash
export CLAUDE_CODE_CERT_STORE=bundled
```